"We think like a technology company that happens to be a bank" is how COO and CIO Mike Giorgio described MVB Bank in Anthropic's case study. CEO and President Larry F. Mazza pointed to future upside in operating leverage and cost management. Behind those remarks was a list of over 130 AI use cases that MVB's teams had identified, among them an internal knowledge assistant and additional operational automations.